A marketing analyst at a language school, Tobias, has to explain why many visitors start the course signup and never finish. He wants an AI assistant that can draw on several kinds of website data, and he needs to know which kinds are within reach before he plans his report.

The Zoho PageSense MCP connector, listed on the Claude marketplace, can access insights from five areas: experiments, heatmaps, funnels, polls, and visitor analytics. For the signup question, Tobias could start with funnels and heatmaps and then look at polls, and all three are among the areas the connector can reach. According to the listing, the connector lets AI assistants analyze website visitor behavior using natural language, so he would phrase his questions in everyday sentences.